If a computer's managed settings and the Enterprise Admin Console disagree about a restrict-only switch, Claude Code goes with the tighter of the two for a signed-in developer. A looser value in one place therefore doesn't undo the restriction set in the other. Switches handled under this stricter-value rule include `sandbox.enabled`, `allowManagedHooksOnly`, and `permissions.disableBypassPermissionsMode`.